Every Sunday a running-club app produces training recaps for its members, and nobody minds if they arrive late. The developer already operates a coaching chatbot on Claude Managed Agents and plans to push the recaps through it, assuming unhurried work will be cheaper there.

It will not be discounted that way. The Batch API is the Claude Platform option for cutting costs on non-time-sensitive tasks, but its discount is a Messages API modifier that does not apply to Claude Managed Agents sessions. Those sessions are stateful and interactive, and they have no batch mode.

Splitting the work solves it. The weekly recaps go through the Batch API, where the batch discount can also be combined with prompt caching discounts. The coaching chatbot stays on Claude Managed Agents and is budgeted without any batch reduction.